Luis maintains a login service and has been burned by fixes that began changing files before anyone agreed on the approach. His habit was to paste "don't edit anything yet, describe your steps first" at the top of each request to Claude Code.

The Claude Code command `/plan [open|description]` replaces that habit. It has Claude write a plan before starting the work, either in plan mode or in a sidebar. Luis can run `/plan` alone, or add an optional description so that Claude begins with that task:

```
/plan fix the auth bug
```

Because a Claude Code command is recognized only at the start of a message, `/plan` goes first and the task description follows it as the argument. Luis now runs it before any large change.